**Log and continue, or stop: two reactions in a Managed Agents event loop**

A Ruby program following a Claude Managed Agents (beta) session has to tell a reported failure from a terminated session. After a failure report, work may still be open, so quitting could abandon it; print the message, falling back to `"unknown"` when there is none, and let the loop run on. On termination, leave the loop. The first case is the event type `:"session.error"`, the second `:"session.status_terminated"`.

```ruby
case event.type
in :"session.error"
  puts event.error&.message || "unknown" # no break
in :"session.status_terminated"
  break
else
  # other events
end
```